Branch names are attacker-controlled, which makes them an unsafe place to encode trust. For that reason, the head-branch glob input `exempt_head_branches`, which would auto-pass matching pull requests, comes with a README warning to keep it empty. A second exemption works on paths: when a PR touches nothing outside the prefixes listed in `exempt_path_prefixes`, it passes automatically. Neither input has any value by default. Both belong to Agent Approval Check, the human-approval gate for agent-authored PRs in anthropics/claude-code-action.